**Q: In our eval-tuning setup for a Claude app, one long-running session proposes each change. What of that session's work has to be persisted?**

Its inputs and its reasoning. That session is the proposer/analyzer: the part of a hill-climbing loop (run a fixed eval, change the app, rerun) that studies failures and suggests the next edit. When it lives in its own long-lived session, put three things under the flow directory alongside the rest of the loop's state: the traces it was handed, the scores it was handed, and its rationale for each change. Per-round scores alone record what happened, but after an interruption they can't rebuild the proposer. Those working artifacts let a resumed loop reconstruct it.